**New here. What is a `chan_` ID, and do I have to handle it when I filter costs by project?**

A `chan_` ID belongs to an upgraded project. A classic project, which bundles chats, has an ID that starts with `claude_proj_`. Upgrading it creates a project with its own `chan_` ID, and the classic project keeps the ID it had. Reports from Claude Platform's usage and cost analytics API (beta, header `analytics-usage-cost-2026-08-24`) can therefore list the project under both IDs.

So yes, handle it. When you filter with `claude_project_ids`, add an entry for each ID of the upgraded project:

```
claude_project_ids[]=claude_proj_...&claude_project_ids[]=chan_...
```

When you group by `claude_project_id` instead, be ready to see both IDs in the rows.